An operations analyst at a publisher built an interactive page with a "Summarize" button that sends text to Claude. Today the page opens normally, but the button's request fails.

That pattern matches the boolean key `artifactsClaudeEnabled` being off in Claude Desktop on 3P, the third-party deployment. Labeled "Allow Claude in artifacts" and available since version 19.9903.0, it lets artifacts ask Claude. When it is off, an artifact still opens and its requests to Claude fail. On a device, the key covers every live artifact (an interactive page like his) and every other artifact whose page asks Claude itself.

His administrator can set `artifactsClaudeEnabled` to `true` to let artifacts ask Claude again. If the goal had been to stop live artifacts altogether, `liveArtifactsEnabled` would be the key to turn off instead.